**A whole-month leaderboard for a Claude Enterprise organization**

Ranking a month's heaviest consumers from the legacy `usage_report` or `cost_report` means working through time buckets that arrive oldest first, empty ones included, with `limit` counting buckets. Each bucket stops at its top 100 groups, so smaller groups can be absent from the sums. The beta Usage and Cost Analytics API returns a row for each combination with data and treats `limit` as a row count. Ranking by a metric of your choice over the entire range, or ordering by time bucket, is done with `order_by`.